Pulling only the text, or only the thinking, out of a Claude API response in C# takes two LINQ steps: unwrap each item, then filter by type. The unwrapping is needed because the Anthropic C# SDK wraps every item of `response.Content` in a union type that can contain different variants, such as `TextBlock` or `ThinkingBlock`. That wrapper is `ContentBlock`, and `.Value` exposes the object inside.

```csharp
var texts = response.Content.Select(b => b.Value).OfType<TextBlock>();
var thoughts = response.Content.Select(b => b.Value).OfType<ThinkingBlock>();

foreach (var text in texts) Console.WriteLine(text.Text);
```